# How the Model Context Protocol project is organized

The Model Context Protocol (MCP) is developed in the open, and its community is invited to contribute. A person does not need a change ready in order to get involved.

**Repositories.** One repository, github.com/modelcontextprotocol/modelcontextprotocol, holds the specification, the documentation and the Specification Enhancement Proposals (SEPs), the proposals through which the protocol itself is changed. It is called the specification repository. Every SDK and every tool is kept separately, each in a repository of its own inside the `modelcontextprotocol` GitHub organization.

**Groups.** Work on the protocol is divided among working groups and interest groups. Their meetings appear on meet.modelcontextprotocol.io and are open to anyone, though attendees should read the Antitrust Policy beforehand. Attending a meeting, speaking at one, commenting on a pull request and opening an issue all require neither an invitation nor a role.

**Discord.** The same groups are represented on Discord, where contributors talk about the protocol. A newcomer joins, chooses the working group or channel for their area (`#general` when nothing fits), and posts what they would like to work on in the group's channel. The leads of a group are named on that group's page. Work can be found among the specification repository's open issues or by asking in the channel what needs doing.

**Membership.** One action on the specification repository is restricted: opening a pull request there is limited to members of the `modelcontextprotocol` organization, who follow the repository's CONTRIBUTING.md when they submit changes. People become members through activity on issues or in working groups and interest groups. The Member role on the contributor ladder sets out the requirements and says who sponsors a new member.